The maintainer of an internal developer portal hard-coded a list of valid Claude model names for Amazon Bedrock, copied from Anthropic's table of Bedrock model IDs. A colleague complains that the portal blocks a name which AWS's own page shows, and the maintainer suspects one of the two pages is simply mistaken.

A gap between them is expected. An inference profile ID is a routing prefix such as `eu` or `jp`, a period and the base model ID, and AWS adds prefixes over a model's life. Anthropic's table can therefore differ from AWS's Anthropic model cards:

```text
https://docs.aws.amazon.com/bedrock/latest/userguide/model-cards-anthropic.html
```

Each card lists a model's inference profile IDs along with the regions where each one works. A card can also show regions where the base model ID works with no prefix, which fails in most regions. The maintainer should check the model's card and update the portal's list from it.